An IT lead at a consulting firm is asked to add charity lookups to the company's Claude workspace. Before approving anything, she wants to know what kind of integration it is and which Claude capability it depends on.

The Benevity integration relies on Claude's ability to use remote connectors. Through that capability, the Benevity connector gives Claude access to Benevity's database of nonprofit organizations. On a Team or Enterprise plan, an organization owner adds it from Admin settings > Connectors by choosing Browse connectors, selecting Benevity, and selecting Add to your team. It needs no Benevity account or authentication, so she has no Benevity credentials to arrange for staff.